An online language school wants tutors to watch an agent assemble lesson material live. Its developer knows that the listening request needs a special HTTP setup and is about to swap the HTTP layer for the whole application.

A per-request option is enough. For Claude Managed Agents in the PHP SDK, create a Guzzle client with `'stream' => true` and hand it to the beta `streamStream()` call through `requestOptions`, under the key `transporter`:

```php
$client = new Anthropic\Client();
$streamingClient = new GuzzleHttp\Client(['stream' => true]);

$stream = $client->beta->sessions->events->streamStream(
    $session->id,
    requestOptions: ['transporter' => $streamingClient],
);
```

The transporter is the HTTP client that carries this request. It matters because the default buffered PSR-18 client never returns for the open-ended session event stream. Every other call stays on the default client. Both packages install with `composer require "anthropic-ai/sdk" "guzzlehttp/guzzle"`.